Two flatmates in Hyderabad split their costs, and Farhan is the one who pays the broadband and water bills. His flatmate asks when the last internet bill was settled and for how much. Farhan also expects to look up the same accounts again next month.

He checks these bills with MyBills AI, a Claude marketplace plugin for household bills in India, and it keeps two kinds of record. Bills that a user checks are saved for next time, so the broadband and water bills Farhan looked up will be there when he returns. Each bill that he has paid also remains in his history, along with its amount, date and time. To answer his flatmate, Farhan can read the amount and the payment date from that history entry.